**Lab exercise: a museum label checker on Claude Platform**

*Brief.* Volunteers photograph exhibit labels, and an assistant built on Claude checks the dates and attributions. The museum has its own catalog search, a short list of trusted reference sites and about eighty internal tools. Name the feature for each task before reading the solution.

*Task 1: read the photograph.* Vision lets Claude read and analyze images sent to it.

*Task 2: make catalog hits citable.* Put each hit in a search result content block. The block carries a source and a title, so Claude can cite it the way it cites web search results.

*Task 3: consult outside references.* Two server tools divide this work. The web search tool looks up current information, and the web fetch tool retrieves the full content of a web page or PDF document at a given URL.

*Task 4: stay on trusted sites.* Web domain restrictions are lists of allowed or blocked domains. They govern both web search and web fetch, so the trusted list becomes an allowed list.

*Task 5: avoid flooding the context window with long articles.* Under dynamic filtering, Claude writes and runs code that trims search results or fetched content before any of it enters the context window.

*Task 6: cope with eighty tools.* The tool search tool has Claude search the tool catalog and load just the definitions it needs.

*Task 7: handle a long afternoon of labels.* Context editing, a Messages API feature, removes selected content from the growing history, for example old tool results or old thinking blocks.